**`left_click_drag` and its `from` and `target` inputs**

`left_click_drag` completes a drag in a single call of the Claude API's browser use tool (`browser_toolset_20260801`): it presses at `from`, drags to `target`, and releases. Both inputs are coordinates (`CoordinateTarget`), so element references are not accepted. When a custom drag is needed, two lower-level members divide the work. `left_mouse_down` presses the left button at a coordinate and keeps it held, and `left_mouse_up` lets it go at a coordinate. Your application carries out these actions and should check each coordinate against its viewport.